The `upload` method in the `client.beta.files` namespace of Anthropic's Python SDK sends a local file to the Claude Platform for use in a Managed Agents session (beta). Its `file` argument is a file object opened in binary mode, `"rb"`. The call returns an object whose `id` attribute identifies the uploaded file, and that ID is what a session later refers to.

```python
import anthropic

client = anthropic.Anthropic()

with open("sales.csv", "rb") as f:
    file = client.beta.files.upload(file=f)

print(file.id)
```